**Added `inference_geo` to my requests on Claude Platform on AWS. Opus 5.6 is fine, Haiku 4.5 gives a 400. Bug?**

That is the expected behavior. The `inference_geo` parameter, which picks the geography where inference runs, is supported only on Claude 4.6 and later models on Claude Platform on AWS. Any request that sends it to an earlier model comes back with a 400 error.

Claude Opus 5.6 (`claude-opus-5-6`) falls inside the supported range, while Claude Haiku 4.5 (`claude-haiku-4-5`) predates it. If shared code adds the parameter to every call, drop it for models earlier than Claude 4.6, or move those calls to a Claude 4.6 or later model.